**Glossary: EFS terms for companies that serve Claude to customers**

These entries apply to Enterprise Frontier Safeguards on Claude Platform, for a company whose own customers use Claude through its product.

**Enterprise Frontier Safeguards (EFS).** A beta program available under the company's agreement with Anthropic, such as the Internal use only terms, the Commercial Terms of Service, and the Service Specific Terms. On Claude Platform, accepting the terms gives access only to organizations that don't process protected health information (PHI), and a Business Associate Agreement with Anthropic doesn't change that.

**Customer-traffic organization.** The organization that carries requests from the company's customers. An admin selects it in the Verification Portal when creating or linking an internal organization, then follows the steps on the **Enterprise Frontier Safeguards** card under **Programs**.

**"Set up your organization."** The EFS guide that a company serving Claude to customers follows for its terms, its bucket, and its workspaces. Those three make up the organization setup, and the company completes them once.

**Internal organization.** A separate organization for the company's staff and their own use of Claude. It is eligible for EFS under the same EFS terms, and EFS is set up there in a new workspace. Until it is linked, it shouldn't be used to open the Verification Portal or accept terms, and zero data retention shouldn't be requested for it, because each of these can block the link.

**Link.** The connection between the customer-traffic organization and the internal organization. It can't be undone.

**"Check your setup."** A set of steps in the EFS setup guide. After setting up EFS in the internal organization, an admin follows these steps to verify the result.